Choosing how to picture competitive positioning depends on the market. Platform markets call for an ecosystem map and vertical industries for a value chain map. Natural clustering into strategic groups suggests a tier diagram, many factors at once suggest a radar/spider chart, and two dominant factors suggest a 2×2 matrix, with axis pairs for each industry listed in `references/frameworks.md`. This matching is Step 5, positioning visualization, of the competitive-analysis skill in Anthropic's anthropics/financial-services GitHub repository.